**Q: When a custom command arrives in my Zoom Video SDK web app, how do I read it and find out who sent it?**

Listen for `command-channel-message`, the event that fires when a command is received from another participant over the session's command channel. The payload carries both things you want. `payload.text` is a string that holds the message content, and `payload.senderId` is a number that gives the user ID of the sender.

```javascript
client.on('command-channel-message', (payload) => {
    // payload.text: string - the command message content
    // payload.senderId: number - user ID of the sender
    const message = payload.text;
    console.log('Received:', message);
});
```

The listener must be registered after `client.join()`, or it will not receive messages.